# Before and after: a terse trivia bot on Claude Haiku 5.5

A trivia bot answers in one short line. On Claude Haiku 4.5 its Messages API request had no `thinking` field, set `temperature`, kept `max_tokens` tight, and ended with an assistant turn (a prefill) to skip openers such as "Great question." The Claude Haiku 5.5 version reads:

```json
{
  "model": "claude-haiku-5-5",
  "max_tokens": 4000,
  "thinking": { "type": "adaptive" },
  "output_config": { "effort": "medium" },
  "system": "Give the answer directly, in one line, with no preamble.",
  "messages": [
    { "role": "user", "content": "Category: rivers. Which river flows through Budapest?" }
  ]
}
```

**The prefill left.** Claude Haiku 5.5 rejects prefills, so the system prompt now asks for a direct answer. The category reminder sits in the user turn, which is where context reminders and continuations belong.

**`temperature` left.** Claude Haiku 5.5 requests omit `temperature`, `top_p` and `top_k`. Wording in the prompt steers the style.

**Thinking became explicit.** Leaving the field out would not switch thinking off, because adaptive thinking is on for Claude Haiku 5.5 unless the request sends `thinking: {"type": "disabled"}`. The bot used to run without thinking, so its next adjustment is an effort level lower than the one shown. Claude Haiku 5.5 then thinks less and can skip thinking on simple questions.

**`max_tokens` grew.** Claude Haiku 5.5 has the tokenizer of Claude 4.7 and later models, which yields roughly 30 percent more tokens for the same text, depending on content, so `usage` runs higher even though request and response shapes are unchanged. Thinking also counts toward the limit. With the old value, a reply could stop at `stop_reason: "max_tokens"` before any text appeared. Lowering effort is the other remedy.